# Five misreadings of `idp_hint=claude`

The `idp_hint=claude` parameter appears when a person clicks **Continue with Claude** while adding a connector. Claude then sends the browser to the connector's authorization endpoint:

```text
https://auth.example.com/authorize?response_type=code&client_id=CLAUDE_CLIENT_ID&...&idp_hint=claude
```

The parameter is part of signing in with Claude, a Beta Service whose parameters and behavior can change during the beta.

**"The `client_id` beside it is our OAuth app's ID."** It isn't. `CLAUDE_CLIENT_ID` stands for the client ID that your server uses for Claude.

**"It proves that Claude sent the request."** Anybody can type it into a URL, so it establishes nothing about the client or the person. For that reason your permission screen, the page where a person grants a client access, always appears. It displays the client's name, the host of the client's `redirect_uri` and the account's email address, letting the person spot a client that isn't Claude or a wrong account.

**"It takes priority over everything."** The server uses the first case that fits. A logged-in person skips to the permission screen, unless you choose to treat them as logged out. The parameter comes second. With neither, the login page appears: its Claude button starts your sign-in request, and any other login leads to the permission screen.

**"It forces an instant redirect."** Going straight to Claude's approval page is one option. You can first show your own page with one button that uses an allowed phrase. Put your product's name there, because visitors might come from a plugin (a bundle of connectors and tools) that you didn't publish.

**"It applies every time the saved request is read."** Honor it once per saved request from Claude, so that the person can't end up in a redirect loop.